An application that lets the user keep typing during an async tool loop on the Claude Messages API must keep that text apart from tool results. Each `user` message should then be assembled by one helper, with the text placed after the results. Anthropic's Python tutorial needs this change because it handles a single opening message from the user. Its helper expects nothing but results in the last message: if no response follows them, it pops that message and rebuilds it from stored results, which would drop any user text inside. That helper is `add_results`.